**I want to try my connector's upload tool in Claude, but I can't tell whether my account even has file transfers. Who do I ask?**

Email `mcp-review@anthropic.com`. Testing file uploads and downloads for a Claude connector requires a Claude account with access to file transfers, and that address is the one to use if your account lacks access or you aren't sure. Give the account's email address and ask to have file transfers turned on for testing.

If the account belongs to a Team or Enterprise organization, add the **Organization ID**, which is under **Organization settings > Organization and access**. On those plans an Owner also has to turn on the **File transfers** toggles under **Organization settings > Connectors**. Run your tests with made-up files rather than real ones.